**Q: We just received a demand letter. I assume `/matter-intake` in the litigation-legal plugin will log that matter as `active`, since something formal arrived?**

No, a demand letter is logged as `threatened`. In the `/matter-intake` skill from Anthropic's claude-for-legal repository, a matter's `status` in the `_log.yaml` matter log is derived from its `source`, the field that records how the matter arrived. A `source` of `pre-suit-threat` or `demand-letter` gives `threatened`. A `source` of `complaint-served`, `subpoena` or `regulator-inquiry` gives `active`. The remaining value, `internal-report`, gives `threatened` by default, or `active` if a formal process has started.

The skill's sample row pairs the fields this way for a served complaint:

```yaml
  status: active
  stage: pleadings
  source: complaint-served
```